A tool `description` in the Claude Messages API works well when it covers four things: what the tool does, when Claude should use it, what data comes back, and what each parameter means. The following `get_stock_price` definition misses most of them:

```json
{
  "name": "get_stock_price",
  "description": "Gets the stock price for a ticker.",
  "input_schema": {
    "type": "object",
    "properties": {
      "ticker": {
        "type": "string"
      }
    },
    "required": ["ticker"]
  }
}
```

The single sentence is too brief, and `ticker` has no description of its own. Claude is left with many open questions about how the tool behaves and how it should be used.